**Preparing a repository for several Claude Code sessions**

One engineer can run several streams of work at once, according to Anthropic's AI-native SDLC playbook by Louis Claxton (August 21, 2026). The playbook calls each stream a parallel session: a further full Claude Code instance that handles a separate task in its own git worktree and has no knowledge of the other sessions. A subagent is different. It works within one session as a scoped helper with its own context window and tool limits, and it fits jobs that come up in many tasks, such as checking that the app runs as expected. Parallel sessions increase the number of tasks in flight, and subagents keep each session on its own task.

Every session reads CLAUDE.md, so that file comes first. Running `/init` has Claude generate a starting version from what it finds in the repo. The team then cuts it to a new joiner's day-one needs: commands for build, test and lint, the conventions that matter, and whatever Claude keeps getting wrong.

The remaining infrastructure is a git repository, since isolation comes from worktrees, and permission settings that spare sessions from waiting on approval for commands the organization deems safe. A test feedback loop reduces the supervision needed, because sessions can verify their own work.

Hooks add deterministic guardrails behind skills, which are only advisory. During implementation most of Claude's actions are file edits and shell commands, so build is the phase where hooks can end up firing most. They can stop edits to protected paths such as generated classes or a frozen package, keep credentials out of the diff, and run the formatter and linter after edits so that drift never accumulates.

The playbook says the engineer's job then shifts to orchestrating, and eventually to building and monitoring loops.